Halfway through a data-cleaning script, a graduate student in ecology named Priya gets stuck on a library she has never used. The tutorial she found looks old, and she wants working examples and up-to-date documentation while she codes with Claude.

The Exa connector in the Claude marketplace is aimed at this kind of problem. According to its listing, Exa MCP "finds the best code examples and documentation" and searches billions of GitHub repos, docs sites and StackOverflow to give fresh coding context. Those three places cover public code repositories, documentation pages and programmers' questions and answers. The wording about "best" examples and the scale of the search is the listing's claim.

Priya can open https://claude.com/marketplace/plugins/exa-connector and select "Add to Claude." The page lists a tool named `get_code_context_exa` alongside `web_search_exa`.